A surface, in Claude Code terminology, is any place from which you access Claude Code. There are five: the CLI, VS Code, JetBrains, Desktop, and claude.ai. Every one of them runs on the same engine. Slack and the Chrome extension don't count as surfaces. They are integrations, and each connects to a surface instead of being one.